**Q: TypeScript Agent SDK. How do I tell my own prompts apart from tool results when collecting checkpoint IDs?**

Check the `isReplay` field. In Claude Agent SDK file checkpointing, a checkpoint is the UUID of a prompt you send to start a turn. With `enableFileCheckpointing: true` and `extraArgs: { "replay-user-messages": null }`, those prompts are replayed into the response stream. Tool results arrive as user messages with UUIDs too, but those UUIDs aren't checkpoints, so testing `type === "user"` alone would collect them when you track more than the first message. Use the full condition in your `for await` loop:

```typescript
if (message.type === "user" && "isReplay" in message && message.isReplay && message.uuid) {
  safeCheckpoint = message.uuid;
}
```

Pass the stored value to `rewindFiles()`.